**Troubleshooting: roles and connection for EFS storage on Amazon S3**

These entries cover customer-owned storage for Enterprise Frontier Safeguards (EFS, in beta), where Sealed Safety Data lives in your own S3 bucket.

**I ran the setup file but never created roles. Did I skip something?**
No. Deploying the CloudFormation stack or applying the Terraform file creates all the roles together with the bucket and KMS key. Expect seven, each dedicated to one kind of work and named `anthropic-efs-<RoleDigest>-<ending>`, with a 20-character `RoleDigest` unique to your setup. The endings are `ingest`, `read`, `maintenance`, `media-erasure`, `verify`, `transcripts`, and `review`.

**Anthropic's checks fail after a teammate edited a policy.**
After creation, the bucket, the bucket policy, the KMS key's policy, and the roles have to stay unmodified. You may set `ReviewExpiryDays`; any other change that the checks find makes them fail.

**I belong to two Anthropic organizations. Which one connects the bucket?**
Use the one whose workspaces will store data there. Its ID is the only organization ID the roles accept, so confirm where you are signed in to the Claude Console before connecting.

**I closed the connection dialog halfway through.**
Go to the Data retention page, choose **Organization** at the top, and look under **Storage destinations**. A storage destination is how the Claude Console records your bucket. **Finish setup** resumes a dialog you already started, while **Connect storage** is the button for beginning one.